**Zoom's per-user and per-app request limits**

Ten requests per second for each user and 100 requests per second for each app are the Zoom limits quoted by the Zoom plugin's Team Chat troubleshooting guide, which lives in the anthropics/knowledge-work-plugins repository as part of a partner-built Claude plugin. A Team Chat integration that sends requests faster than these figures allow gets the error "Rate limit exceeded".